**`registryType: mcpb` for Rust servers in the MCP Registry**

`registryType: mcpb` declares an MCPB package, which for a Rust MCP server means a prebuilt binary hosted on GitHub or GitLab Releases. Since the binary is already compiled, end users install no toolchain. The alternative for Rust authors in the MCP Registry (in preview) is `registryType: cargo`, which distributes source via crates.io and requires users to have `rustup`. MCPB is the right pick of the two when the priority is "no Rust toolchain required."